**Making new threads in a Slack channel start on one model**

When a team wants fresh threads in a channel to begin on Sonnet, the request to Claude has to cover the channel explicitly:

```text
@Claude use Sonnet for this thread, and make it the default model for this channel.
```

Claude Tag (Team and Enterprise plans) then records the channel's default model. One setting prevents this: with **Channel member edits** set to **Block** by an Owner or Claude Tag admin, Claude refuses to change the default, and the remaining option is a switch for the current thread only.